When the Model Context Protocol (MCP) project formalized its governance, it chose a structure that matched the way decisions were effectively made at the time. The result was a hierarchy that began with Contributors, rose to Maintainers, then to Core Maintainers, and ended with Lead Maintainers at the top. This four-level model was a starting point, since governance was expected to keep evolving. It was laid out in SEP-932, a Specification Enhancement Proposal created on 2025-07-08 and preserved as accepted.